Restricting an MCP server scope to particular agents of a self-hosted Claude Managed Agents deployment depends on attaching a role in Keycloak, because a scope with none is given to all agents. The role must stay isolated: it contains no other roles and is left out of the default roles and out of all groups. The administrator creates it as a realm role, one per scope, and assigns it on the matching client scope's **Scope** tab.